# Two developers and a blocked terminal session

Tomas and Ines work at a Claude Enterprise organization that uses Inference hooks, which send governed requests to the company's AI security server for an allow or deny verdict before the model runs.

**Tomas:** Claude Code just gave me a policy block. I assumed the hook was only for the website.

**Ines:** It's one hook for all Claude products in the organization. That includes claude.ai, Cowork, Claude Code, Claude for Microsoft 365, Claude Tag and Claude in Chrome, among others, on the web, desktop, mobile, the CLI or Slack. File checks, which are in beta, reach less far than that.

**Tomas:** I typed something harmless afterward and got blocked again.

**Ines:** Your harmless line went out with the full conversation, denied text included. Our server judges the whole transcript, so it will keep refusing until that content is gone, along with any file Claude would reread.

**Tomas:** How do I remove it?

**Ines:** Run `/rewind` and pick the prompt that first brought the content in. If it asks, choose **Restore conversation**. That prompt returns to your input field, where you edit or clear it.

**Tomas:** Odd that Code Review looked at my pull request this morning with no block.

**Ines:** Code Review, the research preview that reviews GitHub pull requests, makes model calls that are never sent to our endpoint. Claude Approvals, in beta, is the same: the pull request content, classifier prompts and tool calls stay out, even for custom classifiers that a repository defines.

**Tomas:** And if I run `/code-review` here?

**Ines:** A local review in Claude Code is governed, so the server gives a verdict on it.